A Claude API Message Batch that depends on a beta feature needs two changes in Ruby code. One is an extra keyword argument, `betas:`, written as a sibling of `requests:`. The other is the path of the call: the Ruby SDK handles such batches through the beta namespace, `client.beta.messages.batches`.

```ruby
# standard batch
client.messages.batches.create(requests: requests)

# batch with beta features; betas holds the betas to enable
client.beta.messages.batches.create(requests: requests, betas: betas)
```